**Which usage numbers belong on a prompt caching dashboard?**

*Our team added `cache_control` to Claude API calls in a Node service, and I've been asked to chart how well it works. What should I record per request? We use the TypeScript SDK, `@anthropic-ai/sdk`.*

Record three fields from `response.usage`. The field `cache_creation_input_tokens` counts tokens written to the cache, `cache_read_input_tokens` counts tokens served from the cache, and `input_tokens` counts tokens that were uncached.

```typescript
const response = await client.messages.create({
  model: "claude-opus-5-6",
  max_tokens: 16000,
  cache_control: { type: "ephemeral" },
  system: "You are an expert on this large document...",
  messages: [{ role: "user", content: "Summarize the key points" }],
});

console.log(response.usage.cache_creation_input_tokens); // written to cache
console.log(response.usage.cache_read_input_tokens);     // served from cache
console.log(response.usage.input_tokens);                // uncached
```

Cache hits show up in the read count, so chart that one most prominently.